**Second turn onward: keep sending null for cache diagnostics?**

*New to this. My Go chat loop sets `PreviousMessageID: param.Null[string]()` once at startup and reuses those params for the whole conversation with Claude. Should that value change?*

Yes. The null belongs to the first turn only. On each turn after that, prompt cache diagnostics in the Claude Go SDK take the ID of the previous response, wrapped with `anthropic.String`:

```go
previous, err := client.Messages.New(context.Background(), params)
if err != nil {
    log.Fatal(err)
}

// for the next request
params.Diagnostics = anthropic.DiagnosticsParam{
    PreviousMessageID: anthropic.String(previous.ID),
}
```

Run that assignment after every response inside your loop, so that `Diagnostics` goes out on each turn and always refers to the response just before it.